The claude-for-msft-365-install `debug` command requires quitting Excel, Word and PowerPoint before clearing a sideloaded Claude for Office manifest, and fully restarting the app afterwards. Removing the file or registry entry does nothing until the app re-reads it on launch, and a backgrounded app counts as still running. Confirm that no process lingers with the command below on macOS, or with Task Manager on Windows. If the config is still stale after the restart, the service-side cache hasn't caught up, so wait or use a fresh `<Id>`.

```bash
pkill -f "Microsoft Excel"
```